**Q: Isn't effort just a friendlier name for the thinking setting? I want cheaper, faster Claude API responses and don't know which to touch.**

They're two separate controls. `thinking` sets whether Claude thinks in thinking blocks. Effort, at `output_config.effort`, sets how much work goes into the whole response.

For lower cost or latency, lower the effort. It scales down everything in the response, thinking included:

```json
{
  "thinking": {"type": "adaptive"},
  "output_config": {"effort": "low"}
}
```

This matters on models where thinking can't be switched off. Claude Fable 5.2, Opus 5.6 and Sonnet 5.6 return a 400 error for `{"type": "disabled"}`. Hiding the reasoning won't save money either, because `display` doesn't change what Claude generates or what you're billed.